# Case study: two Claude Code sessions, one artifact

Priya has two Claude Code sessions open, and both work on the same artifact, which Claude publishes from a file with the Artifact tool. The first session publishes an update. Claude in the second session then tries to publish, and Claude Code turns it away because the artifact now has a newer version. A version published by an editor of the artifact would have had the same effect.

Claude in the second session repeats the publish, and Claude Code stops the repeat with a red line under the Artifact call. If Claude halts there without publishing, what Priya asks for depends on how the line ends.

**Ending one**

```text
Not published: Claude sent the same content again after a newer version of the artifact turned it away. Claude needs to work from that newer version first.
```

Priya asks Claude for three steps: fetch the current version of the artifact, merge its own changes in, and publish again.

**Ending two**

```text
Not published: Claude sent the same content again after a newer version of the artifact turned it away. The artifact hasn't changed since, so publishing it once more should go through.
```

Here Priya simply asks Claude to publish again.

The line can also open with `Not published: Claude sent its changes again over the same file after a newer version of the artifact turned them away.` The same two kinds of ending follow that opening, `Claude needs to work from that newer version first` and `should go through`, and they call for the same two requests.